Comparing local Claude Code sessions with remote ones is possible because the Claude Code Analytics API flags every record: remote usage is marked `true` and local usage `false` in the `is_remote` field. A team that also wants to see which environments its developers work in can group by values like `tmux`, `vscode` or `iTerm.app`. Those are examples of the terminal or environment names reported in `terminal_type`.